A revenue swing of more than 25%, whether up or down, is the point at which a product should be flagged. Separately, the three highest-revenue and three lowest-revenue products should be named every time. Claude receives both instructions from the product performance view of the growth-pulse skill, found in the small-business plugin that Anthropic publishes in the GitHub repository anthropics/knowledge-work-plugins.